**Choosing among sector peers with Claude**

To decide which company in a sector is the best investment candidate, an analyst first needs like-for-like figures. Through S&P Global, Claude can retrieve market cap for size, P/E ratios for relative valuation, revenue growth for momentum and EBITDA margins for operational efficiency. Adding 8 quarters of revenue shows whether growth is lasting or temporary. CRM, NOW and DOCU make a sample SaaS peer group, though any sector with comparable metrics works. S&P Global may require its own subscription or API key. These retrievals open Claude's competitive analysis presentation workflow.